**First time publishing Meta ads from the QuickDesign CLI. Where do I get the ids it wants?**

Three discovery commands list your Meta ids, and a fourth lists your designs:

```bash
quickdesign meta accounts --human
quickdesign meta pages --human
quickdesign meta pixels --account act_X
quickdesign design list --limit 20
```

`quickdesign meta accounts` returns the `ad_account_id`, which has the form `act_…`. `quickdesign meta pages` returns the `page_id`, and you cannot skip it, because publishing requires a page. The `pixels` lookup is optional, though the QuickDesign skill recommends it for the `OUTCOME_SALES` objective. Finally, `quickdesign design list` shows the designs in your QuickDesign library so you can choose which ones to pass to `quickdesign meta publish`.